To find out whether critical-path `rm` commands can run unprompted in a Claude Code `bypassPermissions` session, read the line printed at startup. Where you find it depends on how the session runs: stderr carries it for a `-p` run, and an app built on the Agent SDK sees it only after passing the `stderr` option. The line reports the status of `CLAUDE_CODE_EVEN_MORE_DANGEROUSLY_SKIP_PERMISSIONS`, a variable for v2.1.311 or later that drops a safety prompt and is meant only for isolated environments whose contents can be lost.